**Python: producing the base64 string for a PDF sent to Claude**

*I'm new to this. The Claude Messages API wants base64 in the `data` field of a `document` block, and I have one PDF on disk and another on a website. How do I get that string?*

Both cases end the same way: pass the raw bytes to `base64.standard_b64encode`, then call `.decode("utf-8")` to get a string. For the local file, open it in binary mode:

```python
import base64

with open("document.pdf", "rb") as f:
    pdf_data = base64.standard_b64encode(f.read()).decode("utf-8")
```

For the remote one, download it first, where `pdf_url` is its address:

```python
import base64
import httpx2

pdf_data = base64.standard_b64encode(
    httpx2.get(pdf_url, follow_redirects=True).content
).decode("utf-8")
```

Either `pdf_data` then goes into the block's source: `{"type": "base64", "media_type": "application/pdf", "data": pdf_data}`.